**Q: My MCP tool returns about 120,000 characters, and Claude Code keeps dumping the result to a file. I wrote the server. Can I allow bigger results for just this one tool?**

Yes. In the tool's entry in your server's `tools/list` response, set `_meta["anthropic/maxResultSizeChars"]` to the number of characters you want to allow. By default, Claude Code writes a successful text result to disk once it passes 50,000 characters, which is why you see a file path where you expected the content. The annotation raises that threshold only for the tool that carries it. There is a hard ceiling of 500,000 characters, so a larger value won't get you past that. For your case, any value above 120,000 and no higher than 500,000 works.